After a heated exchange, a freelance consultant realizes he posted a personal attack in anthropics/claude-for-financial-advisors, Anthropic's GitHub repository for its financial advisor plugin. He wants to know what can happen to him, who decides, and whether the people running the project are held to the same standard.

The enforcement part of the repository's Code of Conduct gives three possible outcomes for a participant who violates it: a warning, a temporary ban, or permanent removal from project participation. The project maintainers determine which applies. The wording is "may be," so no particular penalty is fixed for a given violation. On his last question, the maintainers are not exempt. Those who do not follow the Code of Conduct, or who do not enforce it, may face the same consequences as any other participant.